Once Claude asks for a tool by name, the application has to run the matching Python function with the given input. The Claude Academy course "Claude with Amazon Bedrock" handles this with one conditional branch per tool name, where `**tool_input` unpacks the input into keyword arguments. A name with no branch produces an "Unknown tool name" exception. These lines come from the routing function, `run_tool(tool_name, tool_input)`:

```python
    elif tool_name == "set_reminder":
        return set_reminder(**tool_input)
    elif tool_name == "add_duration_to_datetime":
        return add_duration_to_datetime(**tool_input)
    else:
        raise Exception(f"Unknown tool name: {tool_name}")
```